A yoga studio owner posts the same picture to Instagram and Facebook and asks whether that means making two designs. According to the worked example for the social-content-engine skill in Anthropic's small-business plugin, it does not. A repurposed row reuses an earlier design and costs no generation. In the sample calendar for Okonkwo Mechanical, the Jul 8 Instagram design is reused for Facebook at 1200×630.

Claude spells this out after presenting the calendar. Before moving on, it restates the split of rows, counting those that go through Canva, those that are repurposes and those that are text-only email, and then asks the owner to lock the calendar:

```
Six rows go through Canva. One row is a repurpose of the Jul 8 design, so
it costs no generation. One row is text-only email. Good to lock this?
```